**Q: I'm following the Admin API steps for customer-owned storage end to end for our platform's EFS bucket. Anything I should do differently?**

Two things change when the bucket is your own and you're connecting it to offer Enterprise Frontier Safeguards (EFS) to customers on Claude Platform. First, register the bucket without a user profile ID; leave it out of the request. Second, if you use a customer-managed key, create and validate it, then stop before the attach step. That stop matters because attaching a customer-managed key is permanent. Authenticate these Admin API calls with a credential from the "Authenticate your requests" procedure, not the one used for onboarding calls.